Claude Platform's examples of promptable and non-promptable offerings, such as coding assistants, travel search and meeting recaps, each describe a typical version of that product. Promptable and non-promptable are the two classifications that an offering can receive. An example does not settle the answer for a specific product, which might work differently from the typical one. A developer classifies the actual product by what its end customers, the people using it, can do. Small product decisions can change the result, such as letting end customers open a chat on a meeting recap.